`thinking` blocks from the two 5.6 models have almost no outside readers on the Claude API. Those from Claude Opus 5.6 are read by no other model, not even Claude Sonnet 5.6, Claude Fable 5.2 or Claude Mythos 5.2. Those from Claude Sonnet 5.6 are read by one other model, Claude Opus 5.6. A switch from Claude Sonnet 5.6 to Claude Opus 5.6 therefore keeps the reasoning, and every other move away from either is a downgrade that drops it for that request.